**Scrolling the screen without PageUp or PageDown**

PageUp and PageDown are not to be used for scrolling in the computer toolset of the Claude beta Messages API, according to the description of the action built for that job. The action can target a specific (x, y) pixel position, or it can fall back to the current cursor position if no `coordinate` is supplied, as in this input:

```json
{"scroll_direction": "up", "scroll_amount": 2}
```

That action is named `scroll`, and `BetaComputerScrollInput` defines what it accepts.